A technical writer, Rosa, uses Claude Code in VS Code to update the code samples in her team's guides. She always reviews the before-and-after comparison of each file. Today the comparison is missing, and she sees `Diffs didn't load`. Her workaround is to open the old and new text side by side and compare them by eye.

A diff is that view of what changed in a file, and Claude Code gives two ways to get it back in VS Code. Rosa can click a diff to try again, or she can reload the window.

The related message `Couldn't load the diff view or code colors` has the same two remedies. If Rosa sees that wording instead, she again either clicks a diff for another attempt or reloads the VS Code window.